An engineering manager, Yuki, wants average reply lengths from Claude Code for the main conversation only. Her current figure mixes in output from compaction and from subagents her team defined.

Two attributes on Claude Code's `claude_code.assistant_response` OpenTelemetry event let her slice the data. `query_source` names the subsystem that issued the request, with values such as `"repl_main_thread"`, `"compact"`, or `"agent:custom"` for a user-defined subagent. `model` holds the model identifier, for example "claude-sonnet-5".

Yuki filters on `query_source` equal to `"repl_main_thread"`, groups by `model`, and averages `response_length`, the response text's length in characters. Those three `query_source` values are examples, so her report should allow for others. The events are exported once `CLAUDE_CODE_ENABLE_TELEMETRY=1` is set and `OTEL_LOGS_EXPORTER` is configured.